Session metadata stays listable even while an organization's customer-managed encryption key is unusable, but the transcripts themselves do not. For local sessions, meaning those on users' machines, Anthropic's Compliance API cannot serve transcript content in that state. A successful listing is therefore no assurance that the content request will work. While the key cannot be used, such requests return 503 Service Unavailable.